Diego, a release engineer, tried to add a dry-run flag to a shell command that his publishing skill runs while loading. His hook returned a rewritten command, and Claude Code refused to run the command at all.

That is how the `PreSkillShellCommand` event works in Claude Code (v2.1.332 or later). It fires before injected commands, the shell commands that run as a skill or command loads, and it can block them but can't approve or change them. Returning any `updatedInput`, or `permissionDecision: "ask"` or `"defer"`, blocks the command the same way as `"deny"`.

To let a command through, Diego's script exits 0 with no decision or returns `permissionDecision: "allow"`. The command then runs unless another hook blocks it, so `"allow"` is no override. The dry-run flag has to come from somewhere other than this hook.